**Four monitors, four different alarms**

A drone-survey firm on Claude Enterprise monitors several internal jobs that read Claude data. An engineer preparing to switch off organization-wide recording wants to write one maintenance banner, assuming every job will simply go quiet and catch up later.

Disabling the Compliance API affects four kinds of data, each differently:

- **Activity Feed events:** new activity isn't recorded; earlier events stay.
- **Access Transparency events** (enrolled organizations): recorded, but unreadable until the API is on again.
- **Local session transcripts** (Claude Enterprise organizations): content isn't captured.
- **Plugins, connectors, and connector requests:** keys can't read them through the Admin API with `read:compliance_org_data`.

After re-enabling, the Activity Feed returns the Access Transparency events, and keys can read plugins and connectors again. Activity recording and transcript capture resume only from that point, with no recovery of the gap. Each job therefore needs its own banner text.